Before rolling out automatic in-session vulnerability checks, an engineering manager wants a rough estimate of the extra usage. A typical Claude Code session on her team has about twelve exchanges, eight of which change files, and Claude makes two commits.

With Claude Code's security-guidance plugin, she can expect roughly one review call per turn that changes files and one deeper review per commit. A turn is one round in which the user sends a message and Claude works and replies. Her sample session comes to about eight end-of-turn reviews and two commit reviews. The commit review is agentic, reading surrounding code before it reports, so it may take several model turns per commit.

Caps limit both. The end-of-turn review covers up to 30 changed files per turn and fires at most three times in a row. Commit and push reviews are capped at 20 per rolling hour.